Choosing one workspace is mandatory when a Workload Identity Federation rule on Claude Platform is enabled in several workspaces or all of them, since the minted token is scoped to the workspace you name. On a raw exchange request, add the `wrkspc_...` ID to the JSON body:

```json
{
  "grant_type": "urn:ietf:params:oauth:grant-type:jwt-bearer",
  "assertion": "<JWT>",
  "federation_rule_id": "fdrl_...",
  "organization_id": "<organization UUID>",
  "workspace_id": "wrkspc_..."
}
```

The environment variable for the same purpose is `ANTHROPIC_WORKSPACE_ID`. Users of the `ant` CLI set `workspace_id` inside a federation profile and point `ANTHROPIC_PROFILE` at the profile's name.